**Component paths must exist and stay inside the plugin**

A component path in a Claude Code plugin manifest has to point at something real and has to remain within the plugin root. When the target is missing, `claude plugin validate` reports `Path not found: <path>. The runtime loader will report this as a load failure.`, and you either create the directory or fix the path. When a path climbs out of the plugin directory, the validator reports `Path contains ".." which could be a path traversal attempt: <path>`, and the remedy is to use only paths under the root.